**Do I have to type every prompt to Claude in Microsoft 365? My requests run long and I'd much rather say them out loud.**

Typing is optional. Claude for M365, the set of Claude-powered add-ins for Excel, PowerPoint, Word, and Outlook, includes a feature called Dictation. With Dictation you speak your prompt, meaning the request or question you give Claude, in place of entering it on the keyboard. A long instruction about the file or email you have open can therefore be spoken aloud.